The steps for turning on Anthropic's Cyber Verification Program access in a linked cloud account on Claude Platform aren't the same in every setup. The Claude Help Center covers what each platform needs under What to do after you're approved. One combination calls for reading its own guidance first, because the steps differ on some platforms: using the program together with Enterprise Frontier Safeguards (EFS).